**One error type, two questions: how Go programs read Claude API failures**

When a request made with the Claude API Go SDK fails, the caller has two things to find out, in order: whether the API answered with an error response, and if so, with which status.

The first question is settled by type. Each non-2xx response is returned as an `*anthropic.Error`. A failure at the transport level arrives as some other type; a `*url.Error` that wraps a `*net.OpError` is one example. The standard function `errors.As` tells these apart:

```go
var apierr *anthropic.Error
if errors.As(err, &apierr) {
    fmt.Println(apierr.StatusCode, apierr.RequestID)
} else {
    // transport-level error
}
```

The variable is declared first, and its address is passed as the second argument. A true result means that `apierr` now points to the API error. A false result sends control to `else`, where transport errors belong.

The second question cannot be settled by type. The Python SDK defines `NotFoundError` for 404 and `RateLimitError` for 429, so a Python program orders its `except` clauses from specific to general. Go offers no such chain, because a 404, a 429 and a 500 share the single type `*anthropic.Error`. The distinction lives in a field, `StatusCode`, which the program inspects after unwrapping.

The same value holds a second field, `RequestID`, which gives the ID of the request that failed. Both fields belong to `*anthropic.Error`, so code reads them inside the branch where `errors.As` succeeded and has neither available in the transport branch.